**What the compliance feed logs about MCP tunnels**

If the Cloudflare connector secret of an MCP (Model Context Protocol) tunnel is revealed to a caller, the Claude Compliance API activity feed logs `tunnel_token_revealed`. Access tokens for MCP tunnels are followed with `tunnel_token_minted` on creation and `tunnel_token_revoked` on revocation. Adding an inner-TLS CA certificate to a tunnel yields `tunnel_certificate_added`, and revoking it yields `tunnel_certificate_revoked`. The tunnel's own creation and archiving carry the names `tunnel_created` and `tunnel_archived`. These entries come back from `GET /v1/compliance/activities`.

```
GET /v1/compliance/activities?activity_types[]=tunnel_token_revealed
```